**The managed settings editor on claude.ai flags my Claude Code JSON with "Errors detected in schema", but I'm sure the setting is real. Am I stuck?**

You aren't. The editor for server-managed settings (Claude for Teams and Claude for Enterprise plans) lets you save even when it shows an error for a valid setting. Its schema can lag behind Claude Code releases, which is how a legitimate setting ends up underlined.

Check two things first: the underlined part of your JSON is a documented setting value or hook event, and it isn't a duplicate key. If both hold, click **Save with errors**. Claude Code validates the settings when it loads them, and clients receive the update on their next startup or hourly polling cycle.